An undocumented parameter can vanish from a request sent by the Anthropic TypeScript SDK with no warning. Normally the SDK carries such a value in the body for `POST` or in the query for `GET`. If it never arrives, look at which method you called. The SDK drops extra parameters without notice when the request is a `DELETE`, or when the method defines neither query nor body parameters, as with `client.messages.batches.retrieve()`.